**The defaults for tool result clearing don't suit my agent. How do I control when it starts and how much survives?**

Add options to the `clear_tool_uses_20250919` edit. This strategy is part of the Claude API's context editing beta. In the Python SDK, these arguments go to `client.beta.messages.create`:

```python
betas=["context-management-2025-06-27"],
context_management={
    "edits": [
        {
            "type": "clear_tool_uses_20250919",
            "trigger": {"type": "input_tokens", "value": 30000},
            "keep": {"type": "tool_uses", "value": 3},
            "clear_at_least": {"type": "input_tokens", "value": 5000},
            "exclude_tools": ["web_search"],
        }
    ]
},
```

`trigger` is the threshold: clearing begins once the prompt exceeds 30,000 input tokens. `keep` says how many tool uses remain afterward, three in this case. The optional `clear_at_least` sets the minimum to remove, here 5,000 input tokens. `exclude_tools` lists tools that are left alone, so `web_search` is not cleared.